A junior developer at a language school has the main SDK object in hand and wonders which object actually controls recording of a lesson.

In the Zoom Video SDK for Windows, cloud recording is controlled through a separate object of type `IZoomVideoSDKRecordingHelper`. The app obtains it by calling `getRecordingHelper()` on its `IZoomVideoSDK` instance, and the recording methods such as `canStartRecording()` are called on that helper.

The cloud recording example in the partner-built Zoom plugin, in Anthropic's knowledge-work-plugins repository, checks the returned pointer for null before using it:

```cpp
m_recordingHelper = m_sdk->getRecordingHelper();
if (!m_recordingHelper) {
    std::cout << "Recording helper not available" << std::endl;
    return false;
}
```

In this code `m_sdk` is the `IZoomVideoSDK*` and `m_recordingHelper` is the `IZoomVideoSDKRecordingHelper*`. When no helper comes back, the function reports it and returns false without calling any recording method.